Message threads became supported in the Anthropic TypeScript SDK with version 1.2.0, released on 2026-10-23. Version 1.2.0 also added usage and cost reports by dimension, and it marked the older reports as legacy. On 2026-11-09, version 1.7.0 extended the usage and cost reports with filtering and grouping by parent organization.